**Q: Where does a human sign off in Claude for Manufacturing's RFQ-to-quote chain?**

The `rfq-to-quote` skill has four approval gates, all of them for the estimator:

1. Gate 1: the estimator sends the drafted questions to the customer.
2. Gate 2: the estimator confirms the bid/no-bid recommendation.
3. Gate 3: the estimator confirms the design.
4. The fourth gate: the estimator releases the quote.

The skill is written so that nothing reaches a customer without the estimator releasing it. Claude drafts the questions and the quote, and the estimator decides whether they go out.